Take a text classifier built on Claude. Collect a set of example texts for it to handle, add a mechanism that passes every example through the classifier, and decide how each resulting output will be graded. Those three pieces together, the input examples, the way of running the app, and the way of grading, are what the `/claude-api build-eval` command of the `claude-api` skill means by an eval for a Claude-powered application.